Sofia inherited a runner fleet where someone disabled git's certificate checks long ago to reach an internal test server. Before touching it, she wants to know which connections are really unchecked.

Her fleet is a Claude Code self-hosted environment, in public beta on Team and Enterprise plans, and its sessions use Anthropic-managed git, which carries a session's token to Anthropic. On v2.1.283 or later, the effect of `GIT_SSL_NO_VERIFY` depends on where git runs.

The runner's own clone and fetches run without the variable and check the certificate they're presented. Git inside the session, and a `command` hook, gets `http.sslVerify=false` in place of the variable, so checks stay off for other hosts such as her test server. It also gets `http.<url>.sslVerify=true` entries that keep checks on for Anthropic-managed git. The `checkout` and `post-session` hooks get that same configuration when the session has a repository on Anthropic-managed git.